**Two engineers discuss an expiry timer**

Priya was reviewing Tomas's build agent, which calls the Claude Messages API in a long loop and uses message threads, the beta feature that lets each turn send only the new messages.

**Priya:** Why use threads here at all?

**Tomas:** The loop runs for many turns. Without a thread, the whole conversation is uploaded, validated and tokenized again each time. With one, most of that covers only the new turn, so requests are smaller and time to first token holds lower and steadier.

**Priya:** And this countdown?

**Tomas:** Threads should be expected to expire 5 minutes after the last stored response. If a build runs past that, I skip the continue request.

**Priya:** Five minutes is a planning figure. Threads are best-effort, so one might end sooner. The API might also choose a longer time, at most 1 hour, and it might choose differently for each response.

**Tomas:** Can I request the full hour?

**Priya:** No. The API sets the time each time it stores a response, you can't set it, and you shouldn't rely on getting extra. Every thread is deleted no more than 1 hour after its last use regardless.

**Tomas:** Then my countdown can be wrong in both directions.

**Priya:** Remove it. You don't need a timer. Send the continue request, and if the API can't continue the thread, you get a 404 with the code `thread_not_found`.

**Tomas:** At that point I replay: a new create request with the full conversation, the new messages, `system` and `tools`.

**Priya:** Then continue from the `id` of that new response.